Maieutic won third place in Anthropic's Built with Opus 4.7 hackathon. Its creator, Paula Vásquez-Henríquez, teaches computer science at Universidad del Desarrollo in Concepción, Chile, and is working on a PhD in Artificial Intelligence researching student–AI interaction patterns. She built it because, over the past two years, she has seen more students pass tests without understanding their own code. In her view, autocomplete delivers working code so early that the metacognitive loop, "the thinking-about-your-thinking that actually creates a programmer," never closes.